Versioned filesystem storage in Domino comes from Domino Datasets, which the Claude marketplace listing for the Domino Data Lab plugin also describes as high-performance. Working with them involves creating datasets, taking snapshots to version them, sharing them across projects, and using mounting paths such as `/domino/datasets/`. Within the Domino Data Lab plugin, the component that covers these tasks is `domino-datasets`.